The operations dashboard for a freight-quoting tool charts one number per Claude call, `input_tokens`. Once the carrier tariff tables began to be reused between calls, the chart dropped sharply and stopped describing how much input was being sent.

With prompt caching on the Claude API, `input_tokens` covers only the tokens after the last cache breakpoint, the point up to which the prompt is cached. The real input size is the sum of three fields in the response's `usage` object: tokens read from the cache, tokens written to it, and the uncached remainder. In Python, where `response` is the result of `client.messages.create`:

```python
total_input_tokens = (
    response.usage.cache_read_input_tokens
    + response.usage.cache_creation_input_tokens
    + response.usage.input_tokens
)
```

The dashboard should chart the total and keep the three parts visible. The breakdown matters for understanding both costs and rate limits, since effective caching typically leaves `input_tokens` much smaller than the total input.